A junior developer has tagged the team's AI agent on a ticket and wants to understand what happens in the moments right after. She wonders whether their small server stays busy with the request until the answer is ready.

In the Linear × Claude Managed Agents quickstart (`managed-agents/linear` in anthropics/claude-quickstarts), the inbound half is short. A Linear @mention hits the `/linear-webhook` route. That route calls `sessions.create`, which starts a server-side Managed Agents session, and attaches routing metadata (`linear_session_id` and `linear_org_id`). It then returns 200. Claude runs to idle on Anthropic infrastructure, so the agent's work does not happen on her server.

To read the code, she opens `src/agent.ts`, which handles `sessions.create` plus the `user.message` with the routing metadata. The reply is posted later, when a `session.status_idled` event reaches a different route.